Players of a tabletop game companion chat with an agent that generates campaign maps through a slow tool. While a map is being built, they ask rules questions, and the developer wants the agent to answer them without waiting for the map.

For an agent on Claude Managed Agents, async tools are the fit. Launched in beta on December 9, 2026, they let the agent continue its work and respond to your messages while its tool calls are running.

Turn them on at session creation by including this setting in the request:

```json
{"async_tools": {"type": "enabled"}}
```

Enabling async tools changes how your client answers tool calls. The developer should read the guidance on async tools in Claude Managed Agents and review the client's tool handling code before creating sessions with this setting.